**Am I right that Airwallex AgentOS ships Skills and MCP servers together, with some command-line piece on top?**

Yes. According to its listing in the Claude plugin marketplace, Airwallex AgentOS "bundles pre-built finance Skills with MCP servers," so the ready-made finance Skills and the MCP (Model Context Protocol) servers come in one plugin. The command-line piece is a public CLI, or command-line interface, which the listing says connects your agent to Airwallex's capabilities. The same listing says that the plugin brings Airwallex's global financial infrastructure to Claude and lets you orchestrate actions across your Airwallex account in plain language, such as onboarding suppliers from invoices.